Setting a Claude Tag Bundle's instructions from the Anthropic CLI (`ant`) became possible on 2026-11-16, in a release that also returned instructions on Bundle and filled bundle and target IDs from output. It built on the Claude Tag endpoints for Claude Enterprise organizations from 2.3.0 (2026-10-23) and on the `reply_mode` Slack channel setting from 2.9.0 (2026-11-10). The operation that wrote the instructions, introduced in version 2.10.0, was named Update Bundle.